Amara, a graduate student in cell biology, uses Claude Code in her lab and wonders whether there is a collection of add-ons built for her field rather than for general software work.

There is one: the Life Sciences Marketplace for Claude Code, kept in the GitHub repository anthropics/life-sciences. Its purpose is to provide skills for life sciences research. The repository's README explains the term this way: "Skills are domain-specific workflows that extend Claude's expertise." A skill, in other words, is a workflow aimed at one field of work.

To make the collection available, Amara adds the marketplace from inside Claude Code:

```bash
/plugin marketplace add anthropics/life-sciences
```

Once it is added, she can install the individual life sciences skills that fit her research.